Priya, a marketing analyst whose company uses Claude, uploads a rough first draft of her campaign-reporting workflow and tells a teammate to try it. The teammate looks and finds nothing.

That result is expected. What Priya uploaded is a custom skill, a package that teaches Claude a specific workflow, and custom skills aren't visible to colleagues until the creator shares them. On Team and Enterprise plans she can share the skill when she wants her teammate to have it.

An unshared skill isn't hidden from everyone, however. Admins can see the names of uploaded skills and their sharing status. On Enterprise plans, the organization can also download the skills' files with an Enterprise Admin API key.